Every few seconds, Tomás's logistics dashboard asks a warehouse server whether its available actions have changed. The answer is almost always no, and he wants to drop the timer entirely.

The server uses the Model Context Protocol (MCP), whose notifications let a server tell a client when an update occurs. Under protocol version 2026-07-28, his client opts in by sending `subscriptions/listen` with this filter:

```json
"notifications": {
  "toolsListChanged": true
}
```

A server that declared `"listChanged": true` in its tools capability then sends `notifications/tools/list_changed` on that stream whenever its tools change. Since the client hears about updates, it can poll less often.

Removing the timer would be a mistake, though. MCP notifications are best effort: nothing guarantees that each one is sent or received, particularly across transport reconnects. Tomás lengthens the interval between his `tools/list` calls and keeps them running, so results stay fresh when a notification is lost.